**Q: We have our own way of doing certain reports, plus a few in-house tools. How do I get Claude to fit how we work?**

Three routes appear in Anthropic's Claude product overview. Skills are the first: you can teach Claude new skills, record them and share them with your team, and Claude repeats a saved skill your way. Plugins are the second: you add them from the marketplace to extend what Claude can do. The third route is building your own plugins and MCPs (Model Context Protocol integrations), including local desktop extensions. One of the overview's sample tasks shows a skill at work, with Claude using a "People readout skill" so that an engagement survey readout matches the shape of the previous wave.